**Q: We want a scheduled job to read Claude Academy enrollments overnight. Won't it break when the key expires, or when nobody is logged in?**

Neither will stop it. The Admin API key with the `read:academy` permission, which a Claude Enterprise organization's primary owner creates, has no expiration and isn't tied to any individual person. Anthropic gives the purpose directly: an organization's systems can read Claude Academy enrollment records without anyone signed in. A scheduled job can therefore call the read-only endpoint `GET /v1/organizations/academy/enrollments` with that key on its own, with no person's session involved. The feature is generally available on Enterprise plans for eligible organizations.